**Publishing to the Zoom App Marketplace**

Publishing to the Zoom App Marketplace is a five-step process, according to the Marketplace reference in the Zoom plugin, a partner-built Claude plugin in Anthropic's `knowledge-work-plugins` repository:

1. Complete app configuration.
2. Submit for review.
3. Address feedback.
4. Get approved.
5. Go live.

Review and approval both come before the app goes live.